A wedding planner working in the Claude desktop app needs opening hours and capacity figures from three venue websites. She wonders whether Claude can go and look at those sites itself.

It can, through the browser built into Claude Cowork, which Anthropic announced on August 26, 2026. The browser is part of Cowork on the Claude desktop app. When a task needs to use a website, a browser opens in the side panel, and Claude operates it there. Anthropic lists four things Claude does in it: it navigates webpages, reads them, clicks, and types.

For the planner, the request is an ordinary Cowork task that names the venue sites. Claude moves between pages by navigating and clicking, types where a page needs input, and reads the figures she asked for.